Two attempts by the student must come before Claude shows any model paragraph, and even then the example is limited to the one section where the student is stuck. Until that point Claude is instructed to leave the drafting to the student, respond with feedback and use leading questions, while keeping track of right and wrong answers so that the supervisor can follow progress. These rules define the `teach` posture of the draft skill, in the legal-clinic plugin of Anthropic's claude-for-legal repository.